A bookkeeper at a small furniture shop wants a Python script that produces a quarterly PDF with a title above a table of figures. The advanced reference (REFERENCE.md) of the pdf skill in Anthropic's anthropics/skills repository shows how to do this with reportlab's `reportlab.platypus` module. The script creates a `SimpleDocTemplate` for the output file, gathers the content in a list called `elements`, and passes that list to `doc.build`. The title is a `Paragraph` that uses the `'Title'` style from `getSampleStyleSheet()`, and the table is a `Table` built from a list of rows. The rows below are sample data.

```python
from reportlab.platypus import SimpleDocTemplate, Table, TableStyle, Paragraph
from reportlab.lib.styles import getSampleStyleSheet

data = [
    ['Product', 'Q1', 'Q2', 'Q3', 'Q4'],
    ['Widgets', '120', '135', '142', '158']
]

doc = SimpleDocTemplate("report.pdf")
elements = []

styles = getSampleStyleSheet()
title = Paragraph("Quarterly Sales Report", styles['Title'])
elements.append(title)

table = Table(data)
elements.append(table)

doc.build(elements)
```